The Claude tab in Claude Desktop runs tasks and chats that follow only the fields on the Enterprise Admin Console's **Desktop 3P** pages and, in Claude Desktop 20.24353.0 or later, some `env` variables from the Claude Code JSON that reduce telemetry to Anthropic. For example, if the organization uses the Claude API and sets `DISABLE_TELEMETRY` to `1`, its Claude Code metrics in Claude Console leave out new tasks and chats. To stop product analytics, the admin turns on **Block nonessential telemetry** on the **Telemetry & updates** page.